Message threads gained support in Anthropic's TypeScript Bedrock SDK on 2026-10-22. A developer working with Claude on Amazon Bedrock who wants them should look past the 1.0.0 release, since that version did not yet include them. The first release to do so was version 1.1.0 of the `@anthropic-ai/bedrock-sdk` package.